**Q: My staging test on Claude Fable 5.1 rewrote the system prompt mid-conversation and nothing failed. Safe to ship?**

No. That single success tells you nothing about later requests. Claude Fable 5.1 runs the preserved-thinking check, which ties each `thinking` block to the `system` prompt, `tools` and messages that came before it. While `prefix_mismatch_behavior` is unset, a request that fails the check may return a 400 or may not, and Claude Opus 5.5, Claude Sonnet 5.5 and Claude Haiku 5.5 behave the same way.

You have two recommended routes. Keep the conversation append-only so nothing already sent changes, or set `prefix_mismatch_behavior`, which opts the request in to enforcement. If you do neither, your code has to handle both outcomes: the 400 and the request that goes through without an error.